**Copying a trick from a larger model**

A food-ordering bot runs on Claude Haiku 5.5. Its developer has seen another team on Claude Sonnet 5.5 send background requests while customers dither, and considers doing likewise.

These keep-alive requests refresh the 5-minute prompt cache, which discounts the repeated prefix of a request. Claude Haiku 5.5 reads the cache at 0.1x the input price, against 0.05x on Claude Opus 5.5 and Claude Sonnet 5.5. By list prices, each keep-alive is twice as costly relative to input.

Claude Haiku 5.5 follows the any-model rules instead:

- Turns seconds apart: 5-minute default.
- About 1 gap in 20 or more between 5 minutes and an hour, few longer: 1-hour duration.
- About 60% or more of pauses over 5 minutes also exceed an hour: 5-minute default.